A product built on Claude whose main complaint is slow responses should rank its prompt edits differently from one concerned only with spending. Users feel streamed text directly as delay, so an edit that reduces the amount Claude generates shortens the wait while also lowering cost. In such latency-bound products, that kind of edit deserves earlier attention. It is called output-token prompting.